strip-profile and pitch-deck are the two skills in the Presentations category of the Investment Banking Plugin, which Anthropic publishes in its anthropics/financial-services repository. The strip-profile skill creates information-dense company profiles intended for pitch books. The pitch-deck skill works from pitch deck templates and populates them with data.